The Coursera connector for Claude provides six tools, named in its Claude marketplace listing. They are `coursera_roleplay_practice`, `search_courses`, `search_videos`, `search_hands_on_learning`, `get_course_material` and `coursera_learning_canvas`. Three of the names begin with `search_`, two begin with `coursera_`, and one begins with `get_`. The connector itself integrates Claude with an organization's Coursera learning content.